**Q: Need my Claude agent loop done within a time limit. Tight task budget?**

Probably the wrong tool. A task budget is a token allowance shared across all requests in the loop and visible to the model, and it limits elapsed seconds only indirectly. Tightening it also carries a risk: a budget that is too tight can make the model stop early or scale the task down.

When a user is waiting, pick limits that count seconds. A task timeout in your own code is the enforced stop, and showing the model the elapsed time is the matching signal it can pace itself to. If you also keep a task budget, set it above what healthy tasks need and check your eval, since pressure to finish can cost quality.